**Plugin layout in claude-tag-plugins**

Each plugin in anthropics/claude-tag-plugins, a repository of @claude plugins for SaaS services, lives under `<service>/` and must follow one layout exactly. The manifest, `.claude-plugin/plugin.json`, gives the name, description and version. The folder `skills/<service>-api/` holds `SKILL.md` with the connection guide and core operations, `references/` with full endpoint catalogs that are read on demand, and `scripts/` with executable helpers where present.

```
<service>/
├── .claude-plugin/plugin.json        # Manifest (name, description, version)
└── skills/<service>-api/
    ├── SKILL.md                      # Connection guide and core operations
    ├── references/                   # Full endpoint catalogs, read on demand
    └── scripts/                      # Executable helpers (where present)
```